**A tempting one-word shortcut in a pull request**

An auto repair franchise runs a diagnostics agent on a self-hosted Claude Managed Agents server. Its assertion callback, part of the `oauth_exchange` credential supplier, signs a statement naming the individual mechanic, and the server trades it for a gateway token. A teammate suggests sharing tokens across conversations to cut traffic.

The `reuse` field in the callback's reply controls which sessions can use a token. The default, `session`, restricts it to the session in the request, which suits a token that names one user:

```json
{ "assertion": "<signed JWT>", "reuse": "session" }
```

The value `deployment` lets sessions share the token:

```json
{ "assertion": "<signed JWT>", "reuse": "deployment" }
```

Return `deployment` only for a token that names your organization and no person. These tokens name mechanics, so the callback should keep `session`, either written out or left to the default.